# Design Note: Storing API Key Records in an Internal Inventory

Our inventory tool keeps one row per API key and refreshes a row by calling Retrieve API Key in Anthropic's Admin API. The call is `GET /v1/organizations/api_keys/{api_key_id}`, made with an Admin API key, and it returns an `APIKey` object for one key in the organization. The column choices below follow the endpoint's example response.

**Lookup column.** We store the key's ID as a string, because the endpoint finds a key by ID through its one path parameter, `api_key_id`. The endpoint also accepts an optional `anthropic-version` string header, and our client sends `2026-10-21`.

**Time columns.** The example gives `created_at` and `expires_at` as strings shaped like `2024-10-30T23:58:27.427722Z`. Our parser has to accept that form, including the six digits after the decimal point and the trailing `Z`.

**Nested objects.** Three fields arrive as objects, and for each we keep the `type` next to the identifier:

| Field | Example `type` | Identifier field | Example identifier |
|---|---|---|---|
| `created_by` | `user` | `id` | `user_01WxYzAbCdEfGhJkMnPqRsTu` |
| `principal` | `user_actor` | `user_id` | `user_01WxYzAbCdEfGhJkMnPqRsTu` |
| `scope` | `workspace` | `workspace_id` | `wrkspc_01AbCdEfGhJkLmNpQrStUvWx` |

Although `created_by` and `principal` show the same user ID in the example, they are separate fields with different shapes, so they get separate columns. Each object needs its own mapping code, since the identifier is called `id` in the first, `user_id` in the second and `workspace_id` in the third.